Words, photos, logos, names, sign-in or payment forms and tracking code belonging to the original website all stay out of the copy, and each page gets a check before saving. WeInc makes these statements to mark the limit of what its Claude plugin, Copy Any Design, takes from another site: the design and nothing else.